**What are `connection_type` and `connection_auth_target` for? They showed up in a request body for auth.claude.com that I inherited, and I'm tempted to drop them.**

Leave both in place. In a pushed authorization request to `auth.claude.com` (the POST to `/v1/oauth/par` that sends an approval's details from your back end), this pair of fields is what marks the request as Linked billing:

```python
"connection_type": "organization_shared",
"connection_auth_target": "platform",
```

Linked billing is the Claude Platform beta feature in which a customer approves your OAuth app so that you can bill Claude API requests to their Claude organization. Send the two values exactly as written, in the same JSON body as the `billing:attribution` scope, the customer's `user_profile_id`, and your client assertion.